Elena tested the review process Claude built for her university's staff managers. It mostly works, but she wants rating language quoted differently and one part of the template filled in another way. Her workaround so far is a side document of corrections to send around.

The corrections belong in the skill itself. In Claude Cowork, the first version of a `/manager-review` skill is a starting point. With her working folder selected, she tells Claude what to change:

```
Edit the /manager-review skill with my feedback.
```

She explains the quoting and template changes, then saves the updated skill, which runs with her standards from then on. Next she shares it with teammates. Every people manager then runs the same process with her framework, rating language and template, and calibration compares reviews written against the same bar.